**What belongs in a Claude API routing prompt so that indirect messages still get the right intent label?**

Real customer examples, each paired with the intent behind it. Customers often state needs indirectly, so "I've been waiting for my package for over two weeks now" might be a request for order status even though it asks nothing. A labeled example in a Python prompt string could look like this:

```python
implicit_example = """Ticket: I've been waiting for my package for over two weeks now
Underlying intent: Order Status"""
```

Draw the examples from what your customers actually wrote. When intents are particularly nuanced, also explain in the prompt what sets each one apart. That gives a classifier on a model such as `claude-haiku-5-5` a distinction it can apply to other tickets.